**Q: I'm labeling tickets in our Claude API latency backlog. Should I group them by how many seconds each one might save?**

Group them by what each one puts at risk, since that is how latency levers (individual changes that can shorten a wait) are classified. Request and display settings aim to shorten the wait, or its visible part, while leaving the model's abilities as they were. Loop and output changes alter what the model sees or what it writes. Tradeoffs give up dollars, capability or answers in exchange for seconds. Seconds saved make a poor label up front because they depend on the model, workload, traffic load, time of day and network. Whatever label a ticket gets, it still goes through your eval, the test set that checks quality on your workload.